An administrator reading exported traces from the Claude add-ins for Excel, PowerPoint, Word, or Outlook will not find the text of a fetched page or the results of a search in those tools' outputs. What arrives at the organization's own OpenTelemetry collector is a summary. A result count alongside `ok` or an API error code is the web search tool output. A code, a host, and a character length (the base64 text length when the page is a PDF) make up the web fetch tool output. In Claude for M365, web fetch runs only with a Claude account sign-in.